**We restored from backup and lost some sessions. Does that matter for our upgrade?**

*Nobody deleted anything, but a restore dropped a few sessions from our self-hosted Claude Managed Agents deployment. It's on Kubernetes, release 0.15.0. I figured only deleted sessions get cleaned up.*

Sessions lost in a restore carry the same risk as deleted ones. When you upgrade on Kubernetes from 0.16.0 or earlier, which includes your 0.15.0, the upgrade can permanently delete the `/workspace` volumes of both kinds of session.

To keep any of those files, copy them while the old release is still running. First identify the affected sessions in the log of the dispatcher, the component that manages an environment's sandboxes. Then copy what you need from their volumes using your own Kubernetes tools. Finish the copying before you stop the old release.